A job that polls the Claude Enterprise Compliance API for local sessions active since its previous run needs to filter on most recent activity, not on creation. The suitable filter keeps any session whose final inference call, meaning its last request to the Claude API, falls at or after a chosen moment. It works alongside `created_at` bounds and leaves sort order and paging untouched. On `GET /v1/compliance/apps/sessions/local`, that parameter is `updated_at.gte`.